`deletion_not_run` is an error code that the Compliance API returns in `error.details.error_code` on a 503 of type `overloaded_error`, with the message "The delete was not run, and nothing was deleted." It applies to two calls on a project in the new projects experience or one of its files:

```text
DELETE /v1/compliance/apps/projects/{project_id}
DELETE /v1/compliance/apps/chats/files/{claude_file_id}
```

The code describes only the current request, which removed nothing. A previous request for the same project might already have deleted some of its sessions, or the project itself.